A head of growth at a meal-kit startup, Tomasz, has his week scattered across jobs: writing copy, planning the next campaign, checking how the last one did, watching what rival brands are doing, and telling the founders what is working. He asks whether there is one add-on for Claude that spans all of this.

The Marketing plugin is that add-on. A plugin is a package of skills that gets added to Claude, and this one helps create content, plan campaigns and analyze performance across marketing channels. It also maintains brand voice consistency, tracks competitors and reports on what's working. Tomasz adds it as a setup step in Claude Cowork, then uses skills such as /draft-content and /brand-review. If an admin manages plugins at his company, it may not be available to him yet.